**Claude Agent SDK session functions behind a UI**

The Claude Agent SDK's session management functions, such as `list_sessions()`, `get_session_messages()` and `fork_session()` in Python (`claude-agent-sdk` v0.1.51 or later), are UI-agnostic, meaning they assume no particular front end. Placing them behind a FastAPI route or an Electron IPC handler gives an application the backend for a session sidebar, the panel where users see past conversations and jump back into them. The same primitives work for any interface built on top of the Agent SDK.